Before re-asking a different Claude model after a refusal, a chemistry homework helper logs the event and runs its own rules about whether to try again. Because that retry is custom code on the Messages API, the cheaper retry is not automatic.

This is the one case that calls for handling fallback credit (beta) directly. Server-side fallback and client-side fallback already apply the credit, so apps without custom logic need nothing extra. A hand-written retry sends the `fallback-credit-2026-07-01` beta on both requests and copies the token from `stop_details`, as in this Python:

```python
details = response.stop_details
if details and details.type == "refusal":
    response = client.beta.messages.create(
        model="claude-opus-4-8",
        max_tokens=1024,
        cache_control={"type": "ephemeral"},
        messages=messages,
        fallback_credit_token=details.fallback_credit_token or anthropic.omit,
        betas=["fallback-credit-2026-07-01"],
    )
```

The retry must reach a permitted fallback model within 5 minutes. Some refusals carry no token, which explains the `anthropic.omit` branch.